**Q: I keep mixing up snake_case and camelCase. What are the constructor option names for project and workspace in the Python, Ruby, TypeScript, PHP and Rust clients for Claude Models on Google Cloud (Anthropic managed)?**

Python and Ruby take `project` and `workspace_id`. TypeScript and PHP take `project` and `workspaceId`. Rust uses builder methods instead: call `.project()` and `.workspace_id()` on `google_cloud::ClientBuilder::from_env()`.

Anything you pass this way wins over the environment, so it overrides variables such as `ANTHROPIC_GOOGLE_CLOUD_PROJECT` and `ANTHROPIC_GOOGLE_CLOUD_WORKSPACE_ID`. In Python:

```python
from anthropic import AnthropicGoogleCloud

client = AnthropicGoogleCloud(
    project="staging-project",
    workspace_id="wrkspc_...",
)
```

This client targets `staging-project` even if the shell exports a different project ID. All of these clients are in beta.